`perf_fields` is the optional top-level array in a hillclimb/v2 `state.json` that selects the runtime fields an eval report surfaces. Leaving it out does not remove runtime data from `report.html`. The renderer falls back to a default set of six: `cost_usd`, `in_tokens`, `out_tokens`, `web_searches`, `tool_calls` and `latency_s`.

```ts
perf_fields?: PerfField[]   // PerfField: { id: string, label?: string, unit?: string }
```